**My worker thread appends a new `user` message to the history the moment an async tool produces output. Simple and event-driven. Any catch?**

Yes. On the Claude API, two results for the same async tool call need a response from Claude between them, and appending messages doesn't provide that. The API merges consecutive `user` messages, so a `running` result and a later output placed in back-to-back `user` messages aren't separated at all. Have the worker put its output in a queue and let the tool loop decide when to send it. If the output becomes ready while a request is in flight, it stays queued until the response to that request arrives, and it goes in the message after that response.